An upgrade of a claude.ai project doesn't convert the classic project in place. It archives the classic project and creates the upgraded project, which is in the new projects experience and has its own ID. As a result, an archived classic project might be one that was upgraded. The project tag endpoints, in beta on Claude Platform, can be called with either the classic ID or the upgraded ID.